**`client.messages().create()` and automatic retries in Rust**

`client.messages().create(params).await` in the Claude API Rust SDK comes with retry behavior: the SDK retries failed requests itself. A call can still end in an `Err`, such as a rate limit or a timeout, so the result needs handling. The Rust SDK is in beta, and a minor release (0.1 to 0.2) can change its interface.

```rust
let message = client.messages().create(&params).await?; // the SDK does its own retrying
```